A project manager notices that a ticket in her tracker was updated overnight by a scheduled Claude task, although nobody approved the edit. Her administrator had stopped members from pre-approving tools that change things, and both are puzzled.

The setting in question appears in the Compliance API as `cowork_mcp_always_allow_enabled`, returned by `GET /v1/compliance/organizations/{organization_id}/settings`. Its admin name is "Allow 'Always allow' for connector tools". It reports whether members can choose "Always allow" for connector tools that can make changes, and it applies to Cowork, cloud sessions, and unified Chat and Cowork.

The overnight edit fits a stated exception: even when the value is false, scheduled tasks can run these tools without approval. A false reading confirms that members lack the "Always allow" choice in those products. It gives no assurance that a scheduled task will pause for approval.